**Request goes to `claude.googleapis.com`, API error comes back. Google's ticket queue?**

No, take it to Anthropic Support. With Claude Models on Google Cloud (Anthropic managed), your Google Cloud project is the way in, and `claude.googleapis.com` is the service that serves the API, but Anthropic runs the Claude API itself. API errors count as part of Claude itself, alongside models and rate limits, and Anthropic Support covers all three: https://support.claude.com/en/articles/9015913-how-to-get-support.

One distinction matters before you file. If the underlying trouble is your Google Cloud account, your access, or your billing, Google Cloud Support (https://cloud.google.com/support) is the team that handles it.